A slide-template maintainer has an arrow pointing from one box to the next and needs to know which markup controls its position, size, color and border. The PowerPoint XML Reference of the pitch-deck skill in anthropics/financial-services shows a right arrow in OOXML, PowerPoint's XML format:

```xml
<p:sp>
  <p:nvSpPr>
    <p:cNvPr id="10" name="Arrow Right"/>
    <p:cNvSpPr/>
    <p:nvPr/>
  </p:nvSpPr>
  <p:spPr>
    <a:xfrm>
      <a:off x="3000000" y="2500000"/>
      <a:ext cx="500000" cy="300000"/>
    </a:xfrm>
    <a:prstGeom prst="rightArrow">
      <a:avLst/>
    </a:prstGeom>
    <a:solidFill>
      <a:srgbClr val="E67E22"/>
    </a:solidFill>
    <a:ln>
      <a:noFill/>
    </a:ln>
  </p:spPr>
</p:sp>
```

The shape is a `<p:sp>`, and `<p:cNvPr>` gives its id and name. Within `<p:spPr>`, `<a:off>` sets position and `<a:ext>` sets size, both in EMUs, this XML's measurement unit. The geometry comes from `<a:prstGeom prst="rightArrow">`, the fill from `<a:solidFill>` (here a placeholder color), and `<a:ln>` with `<a:noFill/>` means no outline.

The reference says never to use direct XML for initial shape creation, because shape IDs may collide.